Both `start_new_session=True` and `stderr=subprocess.STDOUT` appear in the `subprocess.Popen` call that launches the shell in Anthropic's Python example for the Claude API bash tool:

```python
self.process = subprocess.Popen(
    ["/usr/bin/env", *unset, "/bin/bash"],
    stdin=subprocess.PIPE,
    stdout=subprocess.PIPE,
    stderr=subprocess.STDOUT,
    start_new_session=True,
    text=True,
)
```

The first gives bash a process group of its own, which allows a timeout to kill every child process. The second interleaves error messages with regular output, in order. Here `unset` holds the `-u` arguments that remove Anthropic credentials from the shell's environment.